**Q: The Agent SDK init message says my MCP server is `pending`. That means it's unusable for this session, right?**

No. In the Claude Agent SDK, the init message (the `system` message with subtype `init`) reports each MCP server's status as of the moment Claude Code sends it. It is a snapshot taken at that instant.

A server that is still connecting when the first turn starts appears as `pending`, carries on connecting in the background, and Claude can use its tools once it connects.

If you want the snapshot taken later, make startup wait: `MCP_CONNECTION_NONBLOCKING` set to `0` holds the init message for the whole connection batch, up to 5 seconds by default, and `alwaysLoad: true` waits up to the same cap for one server's tools.